Around 12 hours a week is what one Cyera employee saved, according to Joe Tustin, who credits Claude with the heavy lifting. She manages a weekly call that goes through tickets, and her agent reaches out to every other participant's agent to confirm that things are current, so the call runs much more smoothly. The arrangement works because each person on that call at Cyera now has an Asana agent.